growth-pulse, the growth-report skill in Anthropic's Small Business plugin, can run with no tools connected, and its instructions state that "Zero connectors is a supported path." In that case Claude asks the owner for exports, such as a CRM deal export, a sales report or an ads performance CSV, and builds the same report from those files. Claude is told to say this plainly and not to stall.